`*.relay.anthropic.com` is a wildcard that a firewall can allow in place of the two hostnames used by the Claude Enterprise MCP tunnel client, `elm.relay.anthropic.com` and `maple.relay.anthropic.com`. With the wildcard, a hostname added later needs no firewall change. A network that filters by exact hostname allows the ones its deployment uses, and Anthropic gives notice before adding another.